**Q: I write plugins for Claude Code, and I'm curious what overhead my logging, env and wasm calls pick up on machines where `sec-default` is seated.**

The `sec-default` security mod hooks `ui.log`, `env.get`, `env.set`, `session.identity`, `session.info`, `session.redact` and `wasm.compile`, so each such call by any plugin runs a chain of hooks. Some carry an extra cost. An `env.set` from outside the organization's tiers waits on the read of managed policy, and so does each `tool.offer` that runs a chain. A `wasm.compile` carries its bytes as base64. One exception applies to `$.env.get`: where the copy built into Claude Code is the only plugin hooking `env.get`, that call runs no chain.